Wen runs a small bakery and uses Claude Pro to plan wholesale orders. She wants to know the exact point at which her chats stop being covered by her subscription and begin to cost extra, so she has been guessing and jotting times in a notebook.

Claude marks that point on screen. With usage credits enabled, a Pro, Max or Ultra subscriber who fully uses an included limit continues at pay-as-you-go, standard API rates. The notification about nearing a limit may stay briefly. As soon as one request has been processed on usage credits, its wording becomes "Now using credits." When Wen sees those words, she knows her work is drawing on her purchased balance. The dashboard in Settings > Usage also shows included plan usage apart from credit consumption.